**Can I skip stopped installs when collecting CA fingerprints?**

*We have three installs of one Claude Enterprise MCP tunnel. One is shut down, and the other two live in the same cluster, so I assumed a single fingerprint would cover us for the compromise check.*

It won't. Print the certificate authority (CA) fingerprint of each install of the tunnel, and count stopped installs and installs that share a cluster or host. In your setup, that means all three.

Point the command at the right install each time. On Helm, use that install's own name and cluster context. On Docker Compose, use its own deployment directory. The resulting list goes to an Owner, who compares it with **Certificates** on the tunnel's page.